An outdated installation is one reason a Fable model may be missing in Claude Code, so the version number is worth checking. Version 2.1.170 is the earliest that supports Claude Fable 5, version 2.1.255 is the earliest for Claude Fable 5.1, and version 2.1.321 is the earliest for Claude Fable 5.2. A developer running 2.1.200, for example, satisfies only the Fable 5 requirement and has to update to reach the two newer models.